**Is `page` a page number? I was going to loop over `page=1`, `page=2` and so on through a service account's workspaces.**

It is not a number. On List Workspaces For Service Account (`GET /v1/organizations/service_accounts/{service_account_id}/workspaces`), a beta organization endpoint of the Claude API, `page` takes an opaque cursor, a string that you copy from the previous response. Make the first request without `page`, read `next_page` from the result, and pass that value as the `page` query parameter in the following request. Keep going until `next_page` is null, which signals that no more results remain. A `page` value that does not match an active membership gets a 400 invalid-request error.